Putting an organization's name in the path instead of its identifier will not work when fetching Security posture results from the Compliance API on Claude Platform. The path accepts only a linked organization's `uuid`, taken from List organizations, and every other value ends in a 404. Trying to narrow the results with a filter after a `?` fails differently: the endpoint takes no query parameters, so sending even one produces a 400. Forgetting the required `anthropic-version` header leads to that same 400.